**`harness_sha` and the `--approve-harness` flag**

`harness_sha` is written by the eval runner, and only when the runner is invoked with `--approve-harness`. It lives in `_state.json`, the state file of a `/claude-api hillclimb` loop that improves a Claude-powered app against a fixed eval. Never edit the value by hand. Beside it, `harness_paths` lists the harness files:

```json
{ "harness_paths": ["eval/run-eval.mjs", "eval/grade.mjs"],
  "harness_sha": "...written by the runner on --approve-harness; never edit by hand..." }
```